When an application has a large number of Messages API requests for Claude and can collect the answers later, it needs a way to run them asynchronously and still get a separate outcome per request. That is the job of batch processing, also called Message Batches. The count of results follows the count of requests: one result comes back for each request that the developer placed in the batch.